**Claude Opus 5.6 returns an empty thinking block despite `"summarized"`**

*My understanding was that setting `display` to `"summarized"` in the `thinking` parameter guarantees text in every thinking block. Yet I got a blank one from Claude Opus 5.6. Is that a bug?*

There is no such guarantee. Claude Opus 5.6 and Claude Sonnet 5.6 can both return an empty thinking block while `display` is `"summarized"`, and this can happen even in a response that finishes normally.

Look at the response's `stop_reason` to narrow down the cause. It tells you whether a refusal or the output limit cut the reasoning off. A value of `max_tokens` points to the output limit. If the response ended normally, the empty block is still within the known behavior of these two models.